A developer building a plant-care app wants users to send a photo of a wilting leaf together with a typed question. She already has single-string messages to Claude working in C#, so she swaps the string for square brackets holding an image and some text. The build stops with error CS9174.

In the Anthropic C# SDK, a message made of several content blocks (images, documents, text or search results) needs an explicit list type. `Content` on `UserMessageParam` takes a `List<ContentBlockParam>`, and a bare collection expression `[...]` in that position does not compile. Constructing the list with `new` fixes the build:

```csharp
new UserMessageParam
{
    Content = new List<ContentBlockParam>
    {
        new ImageBlockParam { Source = new UrlImageSource { Url = "https://example.com/leaf.jpg" } },
        new TextBlockParam { Text = "Why is this leaf wilting?" },
    },
}
```

The file also needs `using System.Collections.Generic;` for the list type.